**On the Anthropic API, if Fable is greyed out in Claude Code's `/model` menu, that means my organization has switched it off, correct?**

Correct, as of Claude Code 2.1.277. That release changed the `/model` picker so that Fable always appears there on the Anthropic API. The entry is greyed out in just one case, which is when your organization's settings disable it. So a greyed-out Fable points to your organization's settings. The changelog describes this behavior for the Anthropic API specifically.